Lena sends Claude two quarterly sales charts at once and asks it to compare them. Her Python crop function always cuts from the first chart, because nothing tells it which picture Claude meant.

The zoom tool in the Claude Cookbook has an optional `image_index` parameter for this, with 0 for the first image and 1 for the second. In the manual Messages API loop, the arguments arrive as a dict in `block.input`. The loop pops the index, defaulting to 0, and checks its range:

```python
inputs = dict(block.input)
image_index = inputs.pop("image_index", 0)
if not 0 <= image_index < len(originals):
    result = [{"type": "text", "text": f"Error: image_index {image_index} is out of range"}]
else:
    result = handle_zoom(originals[image_index], views[image_index].size, **inputs)
```

`handle_zoom` receives the full-resolution original, the size of the resized view that Claude saw, and the remaining coordinates, then returns the magnified crop.